Access policies that you write and audit logging that you run apply to data kept in storage you provide. In one arrangement, that storage covers encrypted prompts, responses, and model reasoning (Sealed Safety Data), readable prompt-and-response copies (Transcripts), and Safety Cases, Safety Notices, and Safety Case Responses (Safety Correspondence). The arrangement is Enterprise Frontier Safeguards (EFS) on Claude Platform on AWS, where you supply storage for every one of those categories. EFS has beta status.